**Trying screen reader mode for a single Claude Code session**

To get plain, labeled, in-order text from the Claude Code CLI for just one session, a user adds a flag when launching it. This suits someone who doesn't want to set an environment variable or edit the settings file. On version 2.1.181 or newer, the flag that enables screen reader mode for that session alone is `--ax-screen-reader`:

```
claude --ax-screen-reader
```